Priya runs a small engineering team that builds agents on Claude Managed Agents. Over lunch, a colleague asks whether an agent could learn from its own work over time, and whether Anthropic has given a talk on the subject. She wants one thing to watch before their next planning meeting.

The talk that fits is "Memory and dreaming for self-learning agents," a session at Code w/ Claude 2026. Its subject was how two things, memory and dreaming, turn Claude Managed Agents into self-learning systems. Dreaming, as the session described it, verifies and enriches an agent's memory between sessions.

A recording is linked from the session's page at claude.com/code-with-claude/session/sf-memory-and-dreaming-for-self-learning-agents. Priya sends that address to her colleague so they can both watch it first.